For a wedding-planning assistant written in Python, the developer wants to step in whenever months of vendor talk are condensed, then resume. Threshold compaction in the Claude Messages API (beta) supports this: `pause_after_compaction` halts after the summary, and a second call continues.

```python
client = anthropic.Anthropic()
messages = [{"role": "user", "content": "Help me plan a June wedding"}]
response = client.beta.messages.create(
    betas=["compact-2026-01-12"],
    model="claude-opus-5-6",
    max_tokens=16000,
    messages=messages,
    context_management={
        "edits": [{"type": "compact_20260112", "pause_after_compaction": True}]
    },
)

if response.stop_reason == "compaction":
    messages.append({"role": "assistant", "content": response.content})
    response = client.beta.messages.create(
        betas=["compact-2026-01-12"],
        model="claude-opus-5-6",
        max_tokens=16000,
        messages=messages,
        context_management={"edits": [{"type": "compact_20260112"}]},
    )
```

This version has two limits. Checking only for the `compaction` stop reason misses a summary blocked by safeguards, where the stop reason is `refusal`; looking for the `compaction` block catches every pause. The API can also pause without writing a summary, so the original messages must be kept in that case.